Creating, updating and deleting the tables and fields of a Zite workspace is handled by six tools in the Zite plugin for Claude, and a seventh gets a table's schema. The plugin's Claude marketplace listing names the table tools as follows:

```
get_table_schema
create_table
update_table
delete_table
```

Its field tools are these three:

```
create_field
update_field
delete_field
```